**Q: I deployed the Claude Enterprise MCP tunnel stack with `kubectl apply`. A colleague says the server cert renews itself daily, so I have nothing to do. True?**

Not for your install. Every `kubectl apply` install of the MCP tunnel stack uses the **Your own server certificate** option, and the daily renewal applies to the setup token and **Your own CA** options.

With your own server certificate, you set the expiry dates of both the certificate and its certificate authority (CA). You renew the server certificate yourself, and you replace its CA yourself, each before the date you set. Requests through the tunnel fail if either expires, so create a reminder for both. The warning on the tunnel's page in claude.ai never covers the server certificate.